**No explanation for a cache miss, though the call worked**

Oskar's spreadsheet assistant forces a particular tool on some turns and lets the model choose on others. The answers come back fine, but when he asks why cached prompts weren't fully reused, he gets no named cause:

```json
"cache_miss_reason": {"type": "unavailable"}
```

This field belongs to the `diagnostics` object of a beta Messages API response, and it compares the request with the one identified by `diagnostics.previous_message_id`. The type `"unavailable"` means the API can't give a diagnosis. The request itself was processed normally, so Oskar's code should not treat it as a failure.

One situation covered by `"unavailable"` matches his setup: `model`, `system` and `tools` are the same as in the previous request, but other prompt-affecting parameters differ, such as `thinking` or `tool_choice`. Oskar's per-turn `tool_choice` switch is worth checking first.